# Staging runbook: integration checks before a Claude Sonnet 5.6 cutover

Use this runbook for systems that leave Claude Sonnet 5.5 and depend on computer use, the MCP connector, or batch requests.

**Step 0: confirm the target.** Teams on a cloud platform begin by looking up that platform's model ID and setup for Claude Sonnet 5.6. For a read-only inventory of likely breakages, send Claude `/claude-api list what breaks moving to claude-sonnet-5-6. Don’t edit code.`

**Step 1: computer use.** Look for the tool version `computer_20251124`, which works with Claude Sonnet 5.5 on Amazon Bedrock.

- Expected on Claude Sonnet 5.6: a 400 error.
- Action: switch to the `computer_toolset_20260801` toolset and revise the agent loop too.

**Step 2: MCP connector server names.** List each configured name.

- A short name of ASCII letters, digits, hyphens, and underscores, such as `build_server-2`, passes untouched.
- Every other name gets a staging request. Claude Sonnet 5.6 returns a 400 error for some that Claude Sonnet 5.5 allows; `localhost:8080` is refused for its colon.
- Action: rename each server that the API rejects.

**Step 3: batch output size.** Find jobs that send the `output-300k-2026-03-24` beta header, which lifts the batch output limit on Claude Sonnet 5.5.

- Expected on Claude Sonnet 5.6: the header does nothing, and extended batch output is unavailable. A request whose `max_tokens` (`maxTokens` in Java and PHP, `MaxTokens` in C# and Go) exceeds the standard limit returns an error, header or not.
- Action: bring the value down to within the standard limit.